Before planning a tool-using Claude application in Go, it helps to separate what exists from what doesn't. Sending requests to the Claude API is supported by the Go SDK. Tool use is supported as well, in beta, under the name `BetaToolRunner`. The missing piece is the Agent SDK, which Go does not have yet.